Retaining every earlier thinking block is the default from a different version in each Claude model family: Opus from Claude Opus 4.5, Sonnet from Claude Sonnet 4.6, Haiku from Claude Haiku 5.5, and Fable and Mythos on all models. A codebase that switches among model classes should not lean on these differing defaults. The recommended practice is to add the `clear_thinking_20251015` strategy, from the Claude API's context editing beta, and set its `keep` explicitly.